**The API shows the bypass permissions flag as false. Can I tell my team that Claude Code's bypass mode is blocked?**

No, false is not evidence of a block. `claude_code_desktop_bypass_permissions_enabled`, a boolean in the Compliance API's effective organization settings (GET `/v1/compliance/organizations/{organization_id}/settings`), is a former admin setting for Claude Code's bypass permissions mode. A false value there does not mean that members are prevented from using the mode.

Blocking happens in Claude Code's managed settings: set `permissions.disableBypassPermissionsMode` to `disable`. Check for that key and value in your managed settings before reporting the mode as blocked, and stop treating the older boolean as the answer.